A solo developer has just wired Claude account login into her budgeting app. It works for the handful of people set up to try it, but a friend who followed the link couldn't get in.

This is how a new app behaves with Sign in with Claude, a beta feature of Claude Platform. Every new app starts in testing, and during testing only the app's test users can sign in. Her friend isn't one of them, so the sign-in isn't available to him yet.

To let other people sign in, she publishes the app, and Anthropic reviews it. Her launch plan needs to include that publishing and review step, because finished code alone doesn't open the budgeting app to any Claude user.